**Q: I'm benchmarking agent configurations back to back on the Claude API, and I worry that later runs benefit from the prompt cache left by earlier ones. How do I keep the comparison fair?**

Reset the cache for each trial. The Claude Cookbook guide "Cost Optimization on the Claude API" (August 9, 2026) does this by prepending a nonce, a value unique to the trial, to the very start of the system prompt. It takes the value from `time.time_ns()`. In Python:

```python
import time

nonce = time.time_ns()  # once per trial
system = f"[trial {nonce}]\n\n" + SYSTEM_PROMPT
```

The nonce is generated once per pass over the eval set, so all tasks within a trial share the same system prompt while each new trial gets a different one.